Ownership of one Claude workspace is passing from a music-school scheduling app's backend team to a sister team, who will run it themselves. The backend team wants it out of their Terraform configuration while it stays alive. They also worry that a careless plan could someday archive their production workspace.

Two Terraform settings cover these cases with the Anthropic provider.

For the handover, use a `removed` block that contains:

```hcl
lifecycle { destroy = false }
```

Terraform then stops managing the workspace without archiving it.

For the production workspace, or anything else that a mistaken plan must never archive, add this to the resource:

```hcl
lifecycle { prevent_destroy = true }
```

If the goal were only a different address for a resource that stays managed, a `moved` block would be the tool.